A bike shop owner wants to know how fast her inner tubes are selling, and she cannot decide whether to judge by last week or by the last month. The inventory-planner skill in Anthropic's small-business plugin (GitHub repository anthropics/knowledge-work-plugins) tells Claude not to choose between them. It calculates two sales velocities, meaning units sold per day, for every item:

```
7-day velocity  = units sold in the last 7 days ÷ 7
28-day velocity = units sold in the last 28 days ÷ 28
```

If she sold 21 tubes in the last 7 days and 56 in the last 28, the rates are 3 a day and 2 a day. Both are always calculated, because the gap between the two rates is itself informative. Here it shows that the recent week ran ahead of the longer period.